A department head wants differentiated plans her teachers can hold in one hand during class. The last ones she saw ran to a dozen pages and rearranged lessons her team had already taught twice.

The integrated science lesson plan from the `k12-lesson-differentiation` skill, in Anthropic's anthropics/k12-teacher-skills repository, is bounded on both counts. The document, identified as `id: teacher_plan`, is capped at 5 pages, which the skill's science reference puts at about 2,000 words rendered. It is organized by phase and reproduces the phase structure of the lesson being adapted, for example Launch Phenomenon → Investigation → Sensemaking Discussion → Explanation Task → Synthesis → Exit Ticket. That sequence is an example, not a template: the skill tells Claude not to invent phases that the original lesson lacks. A lesson with no Synthesis phase yields a plan with no Synthesis phase.